**When Claude skips instructions or stops early**

A grant writer asks Claude Chat to revise a long proposal under six formatting rules. The reply ignores two of the rules and wraps up with the last sections still unrevised. She has been pasting the leftover sections back in one at a time.

Both symptoms suggest that the effort setting is too low for this job. Effort, in Claude Chat and Cowork, controls how thoroughly Claude works through a task before it answers, and lower levels direct it toward briefer thinking and fewer checks. Missed instructions and long work that ends before it is finished are the signs of too little effort.

She should turn effort up, ask again and check whether the new answer follows her instructions. The higher level will take longer and use more of her usage limit.